A licence or permission the customer confirmed, an export or report they showed exists, or records shown back: evidence of this kind, seen in the current run, is required before Claude may say "available now", "works today" or "nothing needed from IT". Without it, Claude lists the open conditions, which include API access under the licence, scope for the integration user, reachability of the deployment, and the existence and scheduling of the export or report. Field mappings carry the label "proposed, unverified" until instance evidence arrives. This conditional-readiness rule is in the `custom-connector` skill of Anthropic's Claude for Manufacturing plugin.